**`build_options()` in the Agent SDK workshop's guided demo**

`build_options()` is the function in `agent.py` that builds the agent's options for the Claude Agent SDK for Python. Every toggle in `config.py` (`ENABLE_TOOLS`, `ENABLE_SUBAGENTS`, `ENABLE_MEMORY`) maps to one block in this function. The workshop presents these options as the whole API surface needed for production agents. With all toggles `False`, the function returns:

```python
ClaudeAgentOptions(
    model="claude-sonnet-4-6",
    system_prompt=BASE_SYSTEM_PROMPT,
    mcp_servers={},
    allowed_tools=[],
    agents=None,
    hooks=None,
    permission_mode="bypassPermissions",
)
```